Tasked with a one-page briefing on Brazil and South Africa, a junior paralegal needs to know who enforces each country's privacy law and what stands out about it.

The compliance-check skill in Anthropic's legal plugin summarizes both in its table of regulations to monitor. It describes Brazil's law, LGPD, as similar to GDPR, the EU's General Data Protection Regulation. According to the skill, LGPD requires appointing a Data Protection Officer (DPO) and is enforced by the National Data Protection Authority (ANPD). For South Africa, the law is POPIA: the skill says the Information Regulator oversees it and that registration of processing is required.

The paralegal can structure the briefing around those points, then confirm each one with authoritative sources. The skill warns that regulatory requirements change frequently and that it does not provide legal advice.